**`tool_choice` omitted: a per-turn decision**

`tool_choice` is the Messages API parameter that governs whether Claude calls a tool. Leave it out and this value applies:

```json
{"type": "auto"}
```

Under it, a model such as Claude Opus 5.6 determines on each turn whether to call a tool or respond directly, so a listed tool can go unused. A call happens when the request maps to the tool's described capability and the answer isn't in context already. Stable knowledge, creative tasks, and conversational turns get a direct reply.